An invitation to a Claude artifact from another organization under the same parent organization (beta, Enterprise plans) places sign-in requirements on the invited colleague. They must use the invited address and be signed in to an organization under that parent. A colleague with several organizations or a personal account switches to the right one first, or else sees "This invitation isn't available" or "Page not found." Commenting, editing, or opening a doc or sheet also requires Artifacts to be turned on in their own organization.